"Hillclimb-shaped" is the reason the Claude API skill recommends `runner-scaffold.mjs` as the starting eval runner. Hillclimbing means adding variants of a Claude app and comparing them with the baseline, and with the scaffold a later `v2` costs one flag, not a refactor. Already built in are rep-aware filenames with resume, frozen-pairwise-reference handling, a read-only `_state.json`, jittered backoff, a per-case wall-clock ceiling, a served-model assertion, a harness-integrity gate and a failure sidecar.